# How to add a Claude re-ranker to a hybrid retriever in Python

These steps follow the example code in the Claude Academy course on Claude with Google Cloud's Vertex AI. They assume a hybrid search (vector plus BM25) whose results each have an `id` and `content`. The re-ranker is a function that has Claude reorder those results.

**1. Write the function.** It takes the candidate documents, the query and `k`, the number of documents to keep. Each document is wrapped in tags, and the pieces are joined with newlines.

```python
def reranker_fn(docs, query_text, k):
    joined_docs = "\n".join([
        f"""
<document>
<document_id>{doc["id"]}</document_id>
<document_content>{doc["content"]}</document_content>
</document>
"""
        for doc in docs
    ])
    # Build prompt with user question and documents
    # Send to Claude with JSON response format
    # Parse and return reordered document IDs
```

**2. Fill in the prompt template** with `k`, `query_text` and `joined_docs`.

````text
You are about to be given a set of documents, along with an id of each.
Your task is to select the {k} most relevant documents to answer the user's question.
Here is the user's question:
<question>
{query_text}
</question>
Here are the documents to select from:
<documents>
{joined_docs}
</documents>
Respond in the following format:
```json
{
"document_ids": str[] # List document ids, {k} elements long, sorted in order of decreasing relevance
}
```
````

**3. Parse the reply.** The prompt requests JSON with one field, `document_ids`, holding `k` ids with the most relevant first. The function returns those ids.

**4. Hand the function to the retriever.** `Retriever` is the class from the course's example code.

```python
retriever = Retriever(bm25_index, vector_index, reranker_fn=reranker_fn)
```

From then on, `reranker_fn` is called automatically once the initial hybrid search completes.